Getting Claude into a Slack channel is something a workspace member can do in four ways with Claude Tag's Claude app. If Claude has drafted, in a direct message, a post for a public channel it hasn't joined, the **Approve and post** button both publishes the post and brings Claude into the channel. A channel suggested in a direct message can be accepted with **Add to channel**. Picking a channel from the weekly suggestion message has the same effect. From within the channel itself, the command is `/invite @Claude`.